# How a formal SEP review works in the Model Context Protocol

Proposals to the Model Context Protocol (MCP), called SEPs, are formally reviewed at regular meetings of the Core Maintainers. These meetings fall within the review window, which opens 6 months before a specification release and closes at soft freeze, 2.5 months before it. One formal review lasts three weeks, counted from the day the agenda is published to the day the vote ends.

The clock starts two weeks ahead of the meeting. Release managers, working with the Core Maintainers, choose the proposals that are ready, then publish the agenda along with links to each proposal. They also send invitations to every proposal's authors and to its working group lead or sponsoring Core Maintainer.

The final week before the meeting belongs to written review. Reviewers leave comments on the SEP's pull request, and the authors and sponsors answer them and pick out the questions that still need discussion.

At the meeting, one of three people presents: the author, the working group lead, or the sponsoring Core Maintainer. The presentation covers the proposal, the questions that remain, and any feedback from implementation. The sponsor then opens the acceptance vote, which runs for 7 calendar days.

Every type of SEP is subject to the review window. The types differ in when they take effect. Process and Informational SEPs come into force once they are accepted and implemented, without waiting for a specification to be published. Extensions follow a publication lifecycle of their own.